The `end-run` action of `cma-server sched` affects only existing dynamic workflow runs (beta) on a self-hosted Claude Managed Agents server. A workflow run is the background execution of a script that an agent wrote to start many agents. Even after `end-run <session-id> --all`, the session's agent can still start another run. Archiving the session prevents that, and you should save any files that you need before you archive.